**Safeguard false positive, defined for Claude Fable 5.1**

A safeguard false positive is a harmless request that a safety classifier blocks by mistake. On Claude Fable 5.1, the Claude API reports a blocked request with `stop_reason: "refusal"`, and benign coding work sometimes receives that result. Claude Fable 5.1's classifiers make this mistake less often than Claude Fable 5's did at launch, but it has not disappeared. Asking Claude Fable 5.1 to find vulnerabilities in source code is a permitted use.